The effort level in Claude's model menu is the setting to raise before asking for a complex app with multiple components, such as an interactive anatomy explorer with tabs, filters and information panels. A higher level lets Claude plan the architecture before it starts building. If the selected model has a thinking toggle, turning it on is the alternative for the same purpose. Both steps are optional.